The Google Docs, Sheets, and Slides connectors begin from Claude. The user starts in a Claude chat, and Claude creates and edits the user's Google files from there. Anthropic describes this as "the other way around" from the Claude for Google Workspace add-on, which puts Claude in a sidebar beside the open file. Both were in beta when announced on October 6, 2026.